A written verdict on a paper, along with code ready for review, is what quant researchers get back from the paper-replication workflow in "The AI Investment Firm", Anthropic's guide. The input is the paper as a PDF. Between the two, the methodology is reconstructed against internal data, an attempt is made to reproduce the result, and out-of-sample and robustness checks are run. Claude Code performs each of those steps.